Scheduled Cowork tasks in third-party (3P) deployments changed with Claude Desktop v18.57950.1 on 2026-12-08. A permission request that got no answer was declined after two hours. Claude then finished the task without that step, and without later steps that needed the person's approval. Before this version, the task waited until the person answered.